**`offline_access` and `online_access`**

`offline_access` and `online_access` are two SMART on FHIR scopes that each cause the token response to include a `refresh_token`. They differ in the kind of refresh token granted: `offline_access` gives a persistent one, and `online_access` gives one that is bound to the session. The fhir-developer skill in Anthropic's Claude for Healthcare plugin lists both in the launch context table of its `smart-auth.md` reference file.